**I'm about to create an account so my company can apply to Claude's Cyber Verification Program. Can I sign up with my personal email for now and swap in my work address afterward?**

Use your work address from the start, because an account's email address can't be changed later. When you apply to the Cyber Verification Program (CVP), Anthropic's program for verified security professionals, as an organization, the account should use your organization's email domain, if applicable. An account created with a personal address keeps that address. Check the email carefully at the moment you create the account, and submit the organization's application from the account that carries the company domain.